# Troubleshooting: the Auto mode check log stops at `requested`

**Applies to:** Claude Desktop deployed on an LLM gateway, where the model provider behind the gateway reviews Claude's actions in Auto mode and returns a decision, called a verdict, for each one.

**Symptom:** You ran a test session in **Auto** mode, exported the diagnostic report, and opened `cli-diagnostics-log.txt`. For the `cli_api_auto_mode_server_check` event, your test produced a `requested` line and no result after it. The session asked for the review, so the next step depends on how the turn ended.

**Actions appeared as `Blocked`.** Either the session couldn't read the verdicts, or the response ended before they arrived. Search the same log for `cli_stream_failed`. If those lines are present, investigate streaming and timeouts. If they are absent, handle the case as you would the `server_unrecognized_result` reason: compare what your gateway returned to the client with the requirements for Auto mode checks. Until Claude Code's built-in safety check ends on February 16, 2027, you can turn off **Server-side Auto mode checks** while you work on it.

**The turn failed with an error.** The request that asked the provider for the review received an error.

**The turn finished normally.** None of the turn's actions got a verdict. Look in your gateway's logs for errors on the requests that asked for the review.

* A `500` or `502` calls for the `beta_rejected` procedure. Find out whether the gateway or the provider refused the request. A gateway that refused it needs to accept both `dangerous-tool-use` beta values and the `safeguards` field.
* With no errors in the logs, open a new session and ask for something Auto mode reviews, such as creating a file outside the project folder or fetching a web page.